At a small game studio, testers post bugs in Slack faster than the developers can sort them. Amara set up a rotating triage duty, yet many reports still go days without any answer.

Claude Tag can watch the channel as standing work, an instruction that keeps applying to new reports as they arrive, and open drafts for anything reproducible. With a code connection such as GitHub in the channel, Amara posts:

```text
@Claude when a bug report lands in this channel, try to reproduce it. If you can, open a draft PR and tag the area owner; if you can't, reply with what you tried.
```

The if/can't branch means that every report gets a reply. A reproducible bug gets a draft pull request, which is a proposed code change opened for review, and any other report gets a list of what was tried.